At a bicycle repair chain, an ordering agent is asked to check stock for four parts, yet the parts database logs only the last two queries. The reply had paused once along the way, and the client looked for tool calls only in the final response.

A turn under Resumable Messages, in beta on the Claude API, can span several responses, and earlier responses can contain tool calls too. The last response is therefore only part of the picture.

When a response has no `available` token and its `stop_reason` is `tool_use`, the client adds that response's `content` to the turn's `assistant` message. It then handles client tools, the ones the shop's own code runs, with the calls from the earlier responses included. For this agent, that covers all four stock checks.